**Q: My `break` does nothing**

*Reading a Claude Managed Agents stream in Go. I put `break` in the case for the terminated event and the `for` loop doesn't end there. Is the SDK misbehaving?*

The SDK is fine. In Go, a bare `break` inside a `switch` leaves only the switch. Label the loop by writing `events:` before `for stream.Next()`, then use `break events`:

```go
events:
for stream.Next() {
    switch event := stream.Current().AsAny().(type) {
    case anthropic.BetaManagedAgentsSessionStatusIdleEvent:
        if event.StopReason.Type != "requires_action" {
            break events
        }
    case anthropic.BetaManagedAgentsSessionStatusTerminatedEvent:
        break events
    }
}
```

Those are the two exits when reading `client.Beta.Sessions.Events.StreamEvents` with the Anthropic Go SDK: a terminated event, or an idle event whose stop reason is not `requires_action`. An idle event with `requires_action` means the session is waiting on your code, so the loop continues.